**Decision guide: tool, skill, knowledge base or code**

When a specialist subagent is folded into a single agent loop (one model running tools in one context window), its contents need new homes. Anthropic's article "Building agents: When to fold subagents into your main agent loop", dated October 22, 2026, sorts them as follows.

**Does the agent need to take an action, read live data from a system, or return a result in a fixed shape?** An MCP tool fits. Anthropic recommends grouping tools by user intent instead of building one per API, because tool choice tends to degrade past 30-50 tool definitions in the system prompt. It also recommends tool search with deferred loading, so that tools load fully only when needed. Hard limits such as validation and approval gates belong in tools too.

**Does the agent need to know how a team does its work?** A skill fits. Skills hold the steps, rules and judgment calls that a specialist's prompt used to carry, along with ordering and domain procedure. `/skill-creator` authors new skills that start well-formed and audits existing ones to trim, deduplicate and restructure them.

**Is it reference material needed only some of the time?** A knowledge base fits. Policies, metric definitions and product specs can sit behind a search or lookup tool the model calls, or ship as reference files inside a skill. Anthropic advises against having code retrieve this material and paste it into prompts.

**Is it cheap and almost always relevant, or purely mechanical?** Code can still handle it. It can load context such as an entity resolution step, and it can do payload construction, stream parsing and resuming a clarification inside tools the loop calls.

**Is it a code step that rewrites the plan from a catalog of rules?** Anthropic says this is no longer needed, because the model decides each step.